`max_tokens`, when set to a large value on a Claude Messages API request, brings a requirement from the Anthropic SDK: the request has to be streamed to avoid HTTP timeouts. The streaming call holds the HTTP connection open with server-sent events. An accumulation helper then collects all of those events into one complete `Message`, identical to the return value of `client.messages.create()`. Code that has no use for text as it arrives doesn't need to handle any events itself.